The contractor who wrote a university library's Claude add-on has left, and his laptop went with him. Hana, the library's systems developer, knows that release 3 was the good one and needs its contents back so that she can continue the work.

Because the add-on is an organization plugin, she can download the content of that plugin version with the Anthropic Rust SDK. The call is `client.organization().plugins().versions().download(VersionDownloadParams)`. It sends `GET /v1/organizations/plugins/{plugin_id}/versions/{version}/content`, a path that names both the plugin and the version she wants.

```rust
// params: VersionDownloadParams; awaiting yields ByteStream
client.organization().plugins().versions().download(params).await
```

Awaiting `download` returns a `ByteStream`. The neighboring `retrieve` method has no `/content` suffix in its path and returns a `PluginVersion`, so `download` is the one Hana needs for the content.